# Decision Guide: Design Plugin Command or Custom Skill in Claude Cowork?

Design teams in Claude Cowork can start from the ready-made commands of the Design plugin or build a skill of their own, which is a saved way of working that runs with the team's standards. The plugin accelerates critique, design system management, UX writing, accessibility audits, research synthesis and dev handoff.

| Your need | Use |
|---|---|
| Audit components for naming, token use and hardcoded values | `/design-system`, which is already structured for this audit |
| Document or extend the design system | `/design-system` |
| Write or review microcopy, error messages, empty states or CTAs | `/ux-copy` |
| Review screens and pull requests (PRs) by your own thresholds and exceptions | A custom `/drift-review` skill |
| Give every squad an identical review on every PR | The shared `/drift-review` skill |

## When to build the custom skill

`/drift-review` is a skill you create yourself. The right moment comes once a drift review, in which Claude lists where screens and PRs depart from the design system, yields a report you would actually post on a PR. Then tell Claude:

```text
Make what we've done in this task so far into a skill called /drift-review.
```

Layer in your severity thresholds, the exceptions you allow, your component-to-code mapping and the comment tone your engineers respond to. Look the skill over afterward, and save it if Claude hasn't.

## When to share it

Share the skill when the design-system team has become the bottleneck for "is this on-system" questions. It carries your tokens, component map, severity scale and exception list, so teammates in other squads run the same review.